**Patch notes pages that hold years of history**

Game studios often keep every update on a single page. A patch notes summarizer needs the newest entries, yet each page it opens brings a large amount of text into the agent's context. The developer's workaround is a prompt line asking the agent to read less.

A configuration setting fits better. Claude Managed Agents (beta header `managed-agents-2026-04-01`) accepts `max_content_tokens` on the `web_fetch` entry of the agent toolset. It caps the amount of fetched page content included in the context, and the value must be a positive integer. The setting applies to `web_fetch` only, not to `web_search`. With the Python SDK:

```python
client = Anthropic()

agent = client.beta.agents.create(
    name="Patch Notes Summarizer",
    model="claude-opus-5-6",
    tools=[{
        "type": "agent_toolset_20260401",
        "configs": [{"name": "web_fetch", "max_content_tokens": 20_000}],
    }],
)
```

In the Claude Console, the field is set in the **Raw** view of the agent's configuration.